An organic LinkedIn poll can explore a professional question, but its respondents form a convenience sample, which should not be presented as representative research. One skill in the Claude marketplace plugin LinkedIn Posts Skills - Automations.app designs a neutral poll and its accompanying text within that limit: `linkedin-neutral-poll-post`.